**Stage 2 of the canva-creator example: the Canva Pro/Teams path**

Stage 2 of the canva-creator skill's worked example, in Anthropic's small-business plugin, covers Canva asset generation on the Pro/Teams path. Claude lists three square-post templates found in the owner's Canva library and asks which to use for the feed posts. After the owner picks "Boutique Square - Cream", Claude creates design shells and supplies links to them. The owner fills in product photos and text in Canva and returns the design IDs, and Claude then exports PNG previews, which the owner approves.